CLAFTS (Claude Drafts), the Gmail application that drafts customer replies with the Claude API, saved its builder Jared Sires two to three hours a day by his own estimate. Anthropic's June 5, 2026 article about him also states the saving as 10–15 hours per week. The shift Sires cared about most, however, was accuracy. With current product details pulled from documentation on every draft, customers received answers tied to whatever had shipped most recently rather than to whatever he happened to remember.